Cache writes with the 1-hour duration cost more than 5-minute writes, and five runs of Claude Opus 5.5 at `high` effort had partly used the longer duration. Anthropic therefore priced those five from token counts alone, at 5-minute cache prices. The general rule in that test was to add tokens with prompt caching and session runtime at list cost, while leaving out the evaluation's additional safety check on tool calls. These are the pricing rules behind the dollar figures in Anthropic's internal defect-search benchmark on Claude Managed Agents.